**Q: What breakpoints does Claude use for MCP Apps? I want to match my media queries to them.**

There are none to match. An MCP App in Claude always fills the width of its container, and there are no fixed breakpoints. Build a responsive layout that works from 320px up to fullscreen, and drive it with container queries and the CSS variables in `hostContext`.

`hostContext` is how the host, meaning the Claude environment that contains your app, passes layout hints to you. It also carries `safeAreaInsets`, the pixel values that tell you how far to keep interactive content from each edge.